**The `flagged-messages` CLI profile**

The `flagged-messages` profile holds the sign-in you use on your own computer to read a Safety Case's flagged messages on Claude Platform, through the beta Safety Cases API. With the admin role in your Claude Console organization, sign in like this:

```bash
ant auth login --profile flagged-messages --scope flagged_messages:read
```

Afterward, `flagged-messages` is the active profile for every client on that computer, not only the CLI. Its token does nothing except read flagged messages, so any other request sent with it fails.